Kwame's analytics server remembers what each connection has done and adjusts the menu of available tools accordingly, so two connections from the same user can see different menus. He justified it with older specification wording that list results "MAY change over the lifetime of the connection."

SEP-2567 (created 2026-03-11, status Final), which removes sessions from the Model Context Protocol (MCP), re-scopes that wording. Results of `tools/list`, `resources/list` and `prompts/list` MAY change over time, but they MUST NOT vary per-connection or as a side effect of other requests on the connection. Kwame's lists may still change when he deploys a new server version or when a user's plan or granted scopes change. The per-connection tracking has to go. Varying a list by the authorization on the request stays allowed. SEP-2567 records the design as accepted, and the current MCP specification holds the authoritative requirements.